On Windows, a new Go project for the Model Context Protocol (MCP) weather server needs a folder, a Go module, the MCP Go SDK dependency and an empty server file. In PowerShell that sequence reads:

```powershell
md weather
cd weather
go mod init weather
go get github.com/modelcontextprotocol/go-sdk/mcp
new-item main.go
```

The three middle commands are identical on macOS and Linux, where `mkdir weather` makes the folder and `touch main.go` creates the file.